**Finding the tool name for a kind of agent work**

An agent that works with files draws on `Read`, `Write`, `Edit`, `MultiEdit` and `NotebookEdit`. For searching there are `Glob`, `Grep` and `WebSearch`, while execution is covered by `Bash` and `Task`. The utility group consists of `TodoWrite`, `WebFetch`, `BashOutput` and `KillBash`, and planning has `ExitPlanMode`. These are among the tools of the Claude Agent SDK, grouped as in its TypeScript Hello World example, and their names go in the `allowedTools` array of the `query()` options.